Priya maintains the proxy that sits between her company's engineers and their model provider. Reading the logs one morning, she notices pairs of requests: one fails with a `400` naming a header value, and a near-identical one follows and succeeds. She wonders whether something is looping.

This is Claude Code's retry without a rejected beta value. The `anthropic-beta` request header carries values that pair with beta capabilities. When a `400` from the LLM gateway or its upstream rejects by name a value that this retry covers, Claude Code sends the request once more without that value. Later requests omit the value too.

The Claude Code version matters. Most values that the retry covers require Claude Code v2.1.314 or later, so Priya should check which version her engineers run if some of them still see the `400`.